**Which caps will drop back on their own**

Nadia handles budgeting for a Claude Enterprise organization at an insurance broker. Some members' spending caps rise and later fall without anyone editing them, and she wants to spot those in advance.

The Claude API's beta spend limit object exposes this through `auto_raise`, a read-only field holding the automatic raise on that limit, or `null` if it has none. Only a Claude Enterprise member's per-user limit can have one. The raise is set when the member's spend limit increase request is approved automatically. Anthropic reverts the limit some time after the raise's `expires_at`, so the reversion isn't tied to that exact moment. Nadia treats any limit with a non-null `auto_raise` as temporarily elevated. She cannot write the field herself, since it is read-only.